**Q: Once Claude for Manufacturing onboarding lists our connector options, I figured I could paste in an API key and have it walk me through setup right there. Correct?**

No. The connector options step of the `onboarding` skill only reports what exists, and there are four things it never does:

- It never describes setup steps for a system outside the four-row setup table. That is the job of the `custom-connector` skill, once the plant chooses.
- It never attempts a connection or takes a credential.
- It never recommends a third-party server.
- It never reports a system as connectable because a search result looked plausible.

An API key would therefore not be accepted during this step, and setup guidance comes later from `custom-connector`.